**How to start a full-screen Claude Security scan**

The Claude Security plugin for Claude Code looks for vulnerabilities in a repository. Adding `--tui` to the `claude-security` command starts a scan and shows its progress full screen in the terminal, and the findings are read in that same view once the scan ends.

Check three things first:

- The `claude-security` command is available on Linux or Windows. It does not run on macOS, and WSL 2 is not supported.
- Node.js 18 or newer is on your `PATH`. Choose 22.13 or newer if you can, since its permission model is more complete.
- The terminal window has at least 30 columns and 8 rows. A width of 94 columns or more puts the code map and the panels side by side.

Then start the scan:

1. Open a terminal in the repository.
2. Run the command with one of the four providers: `anthropic`, `bedrock`, `vertex` or `foundry`.

   ```
   claude-security --tui --provider anthropic
   ```

   On Ubuntu 24.04 and newer, add `--sudo`:

   ```
   claude-security --tui --provider anthropic --sudo
   ```

3. Type `y` to accept the time and the token cost, or `n` to cancel.

To limit the scan to the changes on the current branch, add `--changes`.

Windows takes `--no-sandbox` in place of `--provider`. A scan there has no sandbox and its agents run commands with your access, so read the trust model in the plugin's SECURITY.md before you begin.